**Two things a new Bedrock agent cannot be created without**

Defining an agent with Claude Managed Agents on Amazon Bedrock (beta) means deciding which Claude model it uses and which AWS identity its sessions run as. The identity is an IAM role. The model is given as an inference profile ID, such as `us.anthropic.claude-sonnet-5-5`. That ID also settles location: a leading `us.`, `eu.` or `global.`, for example, controls where the model runs. Developers who look for the inference geo setting won't find it on Bedrock, so the model ID's prefix is the way to choose a location.